A co-founder has left a startup, and the people-operations lead is closing his accounts. She removes ordinary members from Claude all the time, yet this account, an Owner, won't let her change its role or remove it.

On Claude Enterprise plans, the admin permissions in a custom role, including her User Management permission, can't grant or revoke the built-in Owner, Admin, or Primary Owner roles. The exception is Owner access (beta), a permission that gives a custom role an Owner's admin permissions. It can grant or revoke the Owner and Admin roles, though not Primary Owner.

On the Members page, only Owners, Primary Owners, and members with Owner access can change another Owner's role or remove them. She needs one of those people to finish this offboarding.